Segmenting Claude Code usage by account type relies on two dimensions of the Claude Code Analytics API. The kind of customer account, `api` or `subscription`, is stored in `customer_type`. The subscription reported with the usage, `enterprise` or `team`, is stored in `subscription_type`, which is `null` when no subscription type exists, so parsing code has to accept an empty value there. The scope is narrower than these labels might suggest: every record describes usage authenticated against your Claude Console organization and nothing outside it.